A pharmacy-supply ordering app answers one pending request each time its agent stops, and orders keep stalling with other requests unanswered.

In Claude Managed Agents with async tools (beta, header `managed-agents-2026-04-01`), several calls from the agent's scripts can be waiting at once. A thread goes idle with `requires_action` when a call waits on you and nothing else can move without an answer. At that point the `stop_reason.event_ids` array lists every call waiting on you at that moment, so the app should loop over the entire array instead of taking its first entry.

The other idle reason to handle is `end_turn`. It appears when the agent is waiting with no open script and nothing left to read, and it also appears after you interrupt the agent. It therefore doesn't always mean the order was finished.